An engineering manager wants her team's change log to show which access rule was shut off, when, and by whom, and a teammate has been typing those details by hand. The Claude API's Archive Federation Rule endpoint already supplies them.

A 200 response from `POST /v1/organizations/federation_rules/{federation_rule_id}/archive` is the `FederationRule` object, the authorization rule binding an external OIDC identity to Anthropic. An excerpt:

```json
{
  "id": "fdrl_01SDCCSbTxrXDpWc1phhtcfK",
  "type": "federation_rule",
  "name": "prod-deploy-pipeline",
  "archived_at": "2019-12-27T18:11:19.117Z",
  "archived_by_actor_id": "archived_by_actor_id"
}
```

The log entry can draw on `id`, `name`, `archived_at` and `archived_by_actor_id`. The object also includes `description`, `issuer_id`, `issuer_name`, `oauth_scope`, `token_lifetime_seconds`, `applies_to_all_workspaces`, `attributes`, `match` and `target`. The call needs an `org:admin` OAuth access token.